"Cost Optimization on the Claude API", a Claude Cookbook guide published August 9, 2026, shows how to reshape a synchronous tool loop for the Batch API, which accepts only independent, single-shot requests. Its insurance-claim agent pre-fetches every record the loop could request and inlines them in one user message per claim. Only the terminal tools, which record a decision, stay attached. The shared system block keeps an explicit cache breakpoint. In this Python SDK fragment of a request's `params`, `casefile(c)` builds the inlined message for claim `c`:

```python
"system": [
    {
        "type": "text",
        "text": SYSTEM_PROMPT,
        "cache_control": {"type": "ephemeral"},
    }
],
"tools": terminal_tools,
"messages": [{"role": "user", "content": casefile(c)}],
```